A chief technology officer is planning next quarter's roadmap. Some of her product's jobs are simple and must come back fast, while others call for deeper analysis. She wants to know whether another team used one model for everything, and how long its first integration took.

Attention, a company whose AI agents automate sales admin, did not settle on a single model. According to Anthropic's case study, the team integrated three Claude models: Haiku, Sonnet and Opus. It selected the right one for each task based on two criteria, the complexity of the task and its latency requirements, meaning how quickly a response is needed. As for timing, Attention integrated Claude into its core scoring pipeline in under two weeks. That figure refers to the scoring pipeline specifically, so she should read it as the timeline for that one component.